Two details tell the Amazon Bedrock endpoints for Claude apart: the API and the streaming format. AWS event-stream encoding together with `InvokeModel` or `Converse` means the `bedrock-runtime` endpoint. A developer who wants the Messages API on Bedrock, with requests going to `/anthropic/v1/messages` and streaming done over server-sent events (SSE), needs the `bedrock-mantle` endpoint, known as Claude in Amazon Bedrock, and a model available there.